A Claude skill, a set of written instructions that Claude opens when a job matches it, gets better when you return your improved output to Claude. Stay in the same chat as the test run and send a prompt like this:

```
This is a better version of it:

[your improved version]

What would you change about the instructions in the skill in order to do this more reliably?
```

The question asks Claude to propose changes to the instructions themselves.